**Handoff between an operator and an Owner: Docker Compose hosts that used another tunnel's ID**

An operator runs a Claude Enterprise MCP tunnel on Docker Compose, with a first host and one added host. Both had another tunnel's ID in `TUNNEL_ID`. The corrected value is now deployed, and the remaining work is split between the operator and an Owner (Owner or Primary Owner), who acts from **Organization settings > Tunnels** in claude.ai.

**Operator: decide the scope.** Revoking the setup tokens obtained for the correct tunnel is required in every case. The fingerprint comparison and the revocations on a second tunnel are needed only when that tunnel is involved: this install or an added host used its ID or tokens, setup ran for it, or it lists the install's certificate authority (CA). The borrowed ID meets the first condition, so this second tunnel is the wrong tunnel and those steps run.

**Operator: collect fingerprints.** The operator prints the CA fingerprint of this install and of every install on the wrong tunnel, running or stopped, each with its own install name. If the setup-created CA was replaced during the repair because it was revoked on the correct tunnel, the recorded old fingerprint is used.

**Request sent to the Owner:**

1. On the correct tunnel, revoke the setup tokens that we obtained, unless they are already revoked.
2. On the wrong tunnel's page, revoke the tokens that our first host and added host used there, except any that one of its installs still uses.
3. On the same page, revoke the CA with our fingerprint. Leave it if our comparison showed another install there with that fingerprint.

Research preview tunnels (**Beta** badge, **Beta token**, or no **Connect tokens** section) follow this only on release 3.0.0 or later.